# Review comments: an accepted MCP SEP asking to go Final

Context: the Core Maintainers of the Model Context Protocol (MCP) reviewed SEP-1850, a Standards Track Specification Enhancement Proposal with observable protocol behavior. Of the three outcomes open to them for an `in-review` SEP (accept, reject, or return to `draft` with feedback), they chose to accept. The sponsor recorded `accepted` on the PR and in the SEP header. The author now asks for `final`.

**Comment 1: specification text.** The specification prose is in this PR, which is where it belongs. The `schema.ts` changes are here too, but the regenerated output is missing. Please add it.

**Comment 2: changelog and docs.** An accepted SEP needs a changelog entry and any required documentation edits in this same PR. I don't see the changelog entry yet.

**Comment 3: reference implementation.** Keeping it in your fork is fine. It is completed where it lives, whether that is an SDK branch, a fork or a standalone repository.

**Comment 4: conformance.** Because this SEP is Standards Track and its behavior is observable in the protocol, the conformance scenario and `sep-1850.yaml` (the `sep-NNNN.yaml` file for this number) must be merged.

**Comment 5: SDKs.** You asked whether to wait for the SDKs to implement the feature. There is no need, since SDK implementations are not required for Final.

**Comment 6: status header.** Please revert your edit that sets `final`. The sponsor sets that status after verifying the artifacts, and the PR is merged afterwards. From `final`, the next possible status is `superseded`, used when a newer SEP replaces this one. The `withdrawn` status is an exit from `draft`.